While designing tables for a genealogy app, a developer adds a short text column to hold "the place where the family history left off" and plans to keep those rows indefinitely, so that users can return whenever they like.

The value in question is a resumption token from Resumable Messages, a Claude Platform beta that needs the header `resumption-2026-10-08` and supports models such as `claude-fable-5-2`. A paused response returns it in `stop_details.resumption`, and a stream delivers it in `message_delta`:

```json
{"type": "available", "token": "Er0BCkYIBxgC..."}
```

The token is subject to limits: it has a lifetime and a size. Both affect this design. The column width should follow the token's size limit, since the sample above is shortened. The "come back later" promise should follow the token's lifetime.

The beta runs on the Claude API, Claude Platform on AWS, Google Cloud, Microsoft Foundry and Amazon Bedrock (no AWS GovCloud; InvokeModel only on bedrock-runtime).